**I planned to drive both my container cleanup job and my tool timeout from `container.expires_at`. Reasonable?**

Neither should depend on it. In a Claude API programmatic tool calling response (code execution tool `code_execution_20260120` or later), the `container` field looks like this:

```json
"container": {"id": "container_xyz789", "expires_at": "2026-01-20T14:30:00Z"}
```

The `expires_at` timestamp is a short rolling value. It doesn't report the container's real limit, which is 30 days after creation. It also isn't the deadline for returning a tool result: on a paused response it falls after the pending call has already timed out. That call times out after about 4 minutes, counted from the moment Claude's code makes it, and raises a `TimeoutError` inside the code.